A Claude Enterprise organization that wants to end a member's sessions programmatically, instead of clicking through Organization settings > Members, can use the Admin API. This route is in beta and is for Claude Enterprise. It requires an API key carrying the `write:members` scope, created by the Primary Owner. With that key, the Primary Owner sends the request that signs the member out everywhere:

```
POST /v1/organizations/users/{user_id}/sign_out
```

The member keeps their place in the organization and can sign back in afterward.